Five reruns of the same Terraform command have produced five identical denials at a print-on-demand poster store. Google Cloud won't let the developer give an outside account access, and a colleague's earlier attempt had been stopped by a company-wide rule at the encryption key.

Both hit refusals in the Google Cloud Storage setup for customer-owned storage, which belongs to Enterprise Frontier Safeguards (beta) on Claude Platform and stores a workspace's Sealed Safety Data in the customer's bucket. The block has to be cleared first:

- If Google Cloud refuses a grant to an Anthropic account or to Cloud Storage, allow the accounts.
- If an organization policy refuses the key or the bucket, check your other policies.

Then apply again. In a new project, a refused grant or bucket has a different remedy: wait 10 minutes and apply again.